# Supervisor Configuration Versus Student Output in the Legal-Clinic Plugin

The legal-clinic plugin in Anthropic's claude-for-legal repository separates what a supervising attorney configures from what students produce. The practice-area guide written by `/legal-clinic:build-guide` falls on the supervisor's side.

| | Supervisor guide | Student outputs |
|---|---|---|
| Nature | Supervisor configuration document | Student work product |
| Draft label | Not applied | The label exists for these outputs |
| Relationship | Read by student-facing skills before they produce output | Shaped by the guide |

**The label.** The header in question is `[AI-ASSISTED DRAFT — requires student analysis and attorney review]`. The build-guide skill tells Claude not to prepend it to anything build-guide produces, since it is meant for student outputs.

**The location.** A guide sits next to CLAUDE.md in the plugin config directory and does not go in a matter workspace. Its path is `~/.claude/plugins/config/claude-for-legal/legal-clinic/guides/<practice-area>.md`, and the skill creates `guides/` when needed. It is plain markdown, open to hand edits whenever a quick change is wanted.

**How one side governs the other.** In the skill's words, the guide is the dial that moves student-facing skills from "get the work done" to "teach the student to do the work." Intake draws its questions from the supervisor's choices, drafting skills pick a pedagogy posture (assist, guide or teach), cross-plugin checks add a supervision layer around other plugins' skills, and review gates send the supervisor the items the supervisor cares about.

**Where the student must stop.** The skill's checklist asks the supervisor to define sign-off points and offers filing, sending to a client, making a representation and advising on strategy as examples.